HIPAA readiness is Anthropic's arrangement under which data can be retained with safeguards for protected health information (PHI), and it is available on Claude Platform on AWS. That platform has its own documented HIPAA readiness requirements, which should be checked before relying on the arrangement. Coverage is also limited by feature: a feature that is not HIPAA eligible stays outside the arrangement even when a request to it succeeds, so PHI must not be sent through it.